Trying a new AI model without rebuilding an application is possible when the application's integration does not have to change along with the model. Under the heading "Adapt as models change," the Claude Marketplace listing for Ramp Router says that it offers this: businesses keep one integration, test new models that the router supports, and revise which models they use.